**Q: Our company keeps everything in Box. Is there a way to get Claude working with those files?**

Yes. The Claude marketplace lists a Box connector, which connects Claude to your organization's enterprise content in Box. Its listing sums up the purpose in one line: "Find, analyze and create with Box content in Claude." In practice, that covers locating files stored in Box, asking questions about what they contain, and saving new or updated files back to Box. The marketplace listing has an "Add to Claude" link.